**Can I watch a Claude Managed Agents session from my terminal while it runs?**

*I started a Managed Agents session through the API and would like to see what the agent is doing without writing my own event viewer. Is there anything built in?*

Yes. The ant CLI has a command for this, `ant beta:sessions connect`. It attaches your terminal to a Claude Managed Agents session that already exists, loads the transcript so far, and keeps following along live while the agent works.

You aren't limited to watching. From the same view you can send the agent a message, interrupt it, or allow or deny a tool call that is waiting for someone to approve it.

```bash
ant beta:sessions connect sesn_011CZkZAtmR3yMPDzynEDxu7
```

Replace the ID with your own session's ID. The command needs ant CLI version 1.32.0 or later.